To run a handler of one's own each time Claude Code sends a notification, register a hook (an automatically executed command, endpoint, MCP tool call, prompt or subagent) on the `Notification` event. A different need, acting while the assistant's message text streams and appears on display, is served by another Claude Code event. That one is display-only and is named `MessageDisplay`.